Converting a file to plain text and placing the result directly in the message content is the way to give Claude a file such as a .docx or .xlsx through the Claude API. The conversion is needed because those formats are among the file types that the `document` content block doesn't support, so the original file can't be supplied through that block.